**The Caching and Consistency groups of Server Card hosting checks**

**Caching** and **Consistency** are two groups in the MCP Inspector's **Server Card Hosting Checks** report, which examines how a Server Card, the static JSON description of a remote MCP server, is served. **Caching** looks for a `Cache-Control` value of `public, max-age=3600`, an `ETag`, and a `304` response when the card is revalidated with `If-None-Match`. **Consistency** reports the differences between the card and the live connection, and is skipped when nothing is connected. The web client has checked card hosting since Inspector 2.21.0.